Data that was never captured can't be restored, and this explains which losses are final when Anthropic's Compliance API is switched off. Some data is only unreadable for a while. Two kinds, however, are simply not collected during the off period and stay missing after the API is re-enabled. One is new activity for the Activity Feed, the organization-wide event record. The other, in Claude Enterprise organizations, is the transcript content of local sessions.